**Does the web-artifacts-builder skill tell Claude anything about visual design, or is it purely build tooling?**

It does cover design, in a short guideline marked "VERY IMPORTANT". The web-artifacts-builder skill in Anthropic's anthropics/skills repository, which builds multi-component claude.ai HTML artifacts, wants Claude to avoid what is often referred to as "AI slop". It names four things to stay away from: excessive centered layouts, purple gradients, uniform rounded corners and the Inter font. That list makes up the skill's Design & Style Guidelines, so the advice is framed as choices to avoid and does not prescribe a palette or typeface to use in their place.